**Enabling a feature is not free**

Turning on more ways to extend a Claude Agent SDK agent has a cost that applies across the board. Whether the addition is project instructions and skills loaded through `settingSources`, subagents set up with `agents`, callbacks passed in `hooks`, or an external service connected with `mcpServers`, each enabled feature takes up some of the same resource, which is the agent's context window.